To answer Zoom's challenge to a webhook URL, a server sends back the token it received together with a keyed hash of that token. In the REST API + Webhooks example of the partner-built Zoom plugin for Claude, the reply looks like this:

```javascript
return res.json({
  plainToken: req.body.payload.plainToken,
  encryptedToken: hash
});
```

Here `hash` is the hex HMAC-SHA256 digest of `plainToken`, computed with the secret in `ZOOM_WEBHOOK_SECRET`. The `POST /webhooks/zoom` route returns this response before it reaches signature verification, and it does so when the request's `event` field equals `endpoint.url_validation`.